`"WebFetch(domain:example.com)"` is a `disabledBuiltinTools` entry that stops Web Fetch from opening one site in Code sessions of Claude Desktop on third-party (3P). It leaves out subdomains such as `www.example.com`, so pair it with a wildcard entry:

```json
["WebFetch(domain:example.com)", "WebFetch(domain:*.example.com)"]
```

From Claude Desktop 20.24353.0, the entry also applies to Web Fetch in the Claude tab. It has no effect on Web Search or on the shell commands of a task.